**Upper limit on an interleaved thinking budget**

Long tool-using turns can tempt a developer to set a very large thinking budget once the interleaved thinking beta, `interleaved-thinking-2025-05-14`, is on. A cap still applies: extended thinking's `budget_tokens` can be as large as the model's context window and no larger. Going over means reducing the budget to the context window size or less. The Claude API signals the overrun with a 400 `invalid_request_error` that says "`thinking.budget_tokens` should not exceed maximum possible tokens in the context window."